After two weeks of use, a customer support supervisor tells her developer, Kenji, that the team's chat assistant should answer in a different tone and work with a different set of tools. Kenji wants to update the existing assistant rather than create a second one.

His bot comes from the Slack × Claude Managed Agents quickstart (`managed-agents/slack` in anthropics/claude-quickstarts). To change the agent's model, prompt or tools, he edits the agent file, `agents/slack-assistant.md`, whose frontmatter is the configuration and whose prose is the system prompt. Then he runs the `ant` CLI command with no arguments:

```bash
ant apply
```

A bare `ant apply` reconciles every file that the lockfile tracks. The lockfile is `claude-lock.json`, where the agent and environment IDs were recorded at creation. The command publishes a new version of the same agent.